**Q: Regex on file extensions in a command hook. Prompt-hook equivalent?**

State what the regex was meant to prevent. The hook migration guide in the plugin-dev toolkit for Claude Code plugins calls this pattern "Regex → Intent". Its example begins with a command hook, meaning a script-based hook, that matches credential-style file endings:

```bash
if [[ "$file" =~ \.(env|secret|key|token)$ ]]; then
  echo "Credential file" >&2
  exit 2
fi
```

The prompt-based version, which an LLM evaluates, describes the intent in words:

```
"Verify not writing to credential files (.env, secrets, keys, tokens)"
```

The file endings from the regex survive as a parenthetical list of examples, while the instruction itself is about not writing to credential files.